An HR director wants evidence on how staff feel after their employer hands out AI tools, and whether usage shows up in an employee survey. Anthropic's Claude case study on World Wide Technology (WWT) reports figures from WWT's most recent Great Place to Work survey. The share of WWT employees using AI rose from 57% in 2025 to 80% in 2026, above the industry benchmark of 70%. More employees also said they are excited about AI, trust that it is used fairly, and find that AI tools help them. These survey figures describe employees using AI, while the case study counts Claude separately: about 9,000 employees a month, more than any other AI tool at WWT. The company began using Claude with its engineers in February 2026 and extended it to every employee that April.